**Q: I run paid traffic through Voluum. Am I right that its Claude plugin only pulls reports and can't do anything else?**

No, reporting is only one part of it. According to its Claude marketplace listing, the Voluum plugin covers four kinds of work. You can query campaigns, offers, landers and traffic sources. You can run reports and break them down. You can manage automation rules. You can also optimize paid-traffic campaigns. The listing says all of this is done in natural language, so you ask Claude in ordinary sentences for what you want from Voluum, the performance-marketing tracking and analytics platform. Managing automation rules and optimizing campaigns both go beyond reading report data.